After connecting Claude to his company's internal tool servers, a security analyst searches the Helm values file for the setup credential, finds nothing, and assumes the credential is gone. It is still in the cluster.

The deployment is MCP Tunnels, the private beta feature that links Claude to MCP servers in a private network. Its Helm chart receives a Tunnels API token through `--set api.token="$API_TOKEN"`. That flag keeps the token out of the values file, but Helm still records it in the release history, which is stored in Secrets named `sh.helm.release.v1.*`. Kubernetes Secrets are not encrypted at rest by default, so the token can be recovered from the cluster for as long as it has not been revoked.

The analyst's fix is to revoke the token once the install completes. Setup uses it to provision the tunnel and register the CA certificate, and the gateway runs without it.